For a pub-quiz app, a PHP developer needs the simplest possible call: send Claude one question and get an answer back. She is unsure how the request's parameters should be spelled in PHP and whether to pass them as one large array.

The Anthropic PHP SDK sends a message with `$client->messages->create()`, which takes PHP named arguments in camelCase. The output limit, for example, is spelled `maxTokens`:

```php
use Anthropic\Client;

$client = new Client();

$message = $client->messages->create(
    model: 'claude-opus-5-6',
    maxTokens: 16000,
    messages: [
        ['role' => 'user', 'content' => 'What is the capital of France?'],
    ],
);
```

Here `model` selects Claude Opus 5.6, and `messages` is a list of associative arrays, each with a `role` and a `content`. The answer arrives in `$message->content`, an array of blocks whose type should be checked before reading `->text`.